**Q: Ramp's Inspect: what is it, and what can it reach?**

Inspect is Ramp's internal background agent. Speaking with Claude Code creator Boris Cherny in Anthropic's Office Hours series, Ramp CTO Rahul Sengottuvelu said that Inspect "at this point, is basically a digital coworker."

Ramp has tried to give it all the tools that a Ramp builder would have, which Sengottuvelu explained as a product engineer or a design person. He named GitHub, Linear, Slack, Datadog and Sentry, and said there are various other tools as well. Inspect runs on Modal in the background, according to Sengottuvelu.